The finance operations lead at a furniture maker gave her agent one add-on from Anthropic and one that her own team wrote. After a month-end report came out oddly, she wants to confirm which add-ons, and which revisions of them, that run had.

Those add-ons are skills, and a Managed Agents session lists them under `agent.skills`. The Claude API's beta Get Session endpoint, `GET /v1/sessions/{session_id}`, returns that list. In its example response every entry has `skill_id`, `type` and `version`:

```json
"skills": [
  { "skill_id": "xlsx", "type": "anthropic", "version": "1" },
  { "skill_id": "skill_011CZkZFNu9hAbo3jZPRgTmx", "type": "custom", "version": "2" }
]
```

The `type` field separates the two kinds: `"anthropic"` marks an Anthropic skill such as `xlsx`, and `"custom"` marks a custom one, whose ID looks like `skill_...`. The skill `version` values are strings, so her check compares `"2"` as text.